**Marking each sandbox command green or red**

A dashboard that lists the shell commands Claude runs through the code execution tool in the Claude API needs a pass or fail signal for each one. Zero is a pass and anything else is a failure. For a pass, the text to display is in `stdout`, while the error messages explaining a failure are in `stderr`. The number to test is the `return_code` field, found with those two fields in the `bash_code_execution_result` object.